**Q: I assumed that in MCP the user presses a button to run each tool. Is that how tool calls get triggered?**

No. Tools in the Model Context Protocol (MCP) are model-controlled. A tool is a function that an MCP server exposes and runs, such as a flight search or sending a message, and the model decides when to call it based on the user's request. The AI application then sends that call to the MCP server.

Model control does not remove people from the loop, though. MCP emphasizes human oversight of tool use, and tools may require user consent before they execute. An application can, for example, show an approval dialog before an individual tool runs. The decision to call a tool starts with the model, and the application can give users control over what actually gets executed.